Two traps await the developer packaging a C# hotel housekeeping scheduler that asks Claude Opus 4.6 on Amazon Bedrock to summarize shift notes. She plans to ship the AWS configuration file with the region in it and let the other Anthropic package in the project update freely.

For Claude models numbered 4.6 or lower on the `bedrock-runtime` endpoint, which don't support API version `2026-10-21` on Bedrock, the C# package to install is:

```bash
dotnet add package Anthropic.Bedrock --version 0.14.1
```

The first trap is the region. Version 0.14.1 of `Anthropic.Bedrock` can't use the region from the AWS configuration file, so the `AWS_REGION` environment variable has to be set wherever the scheduler runs.

The second is the companion package. If the project also references `Anthropic`, that package must stay below version 13.